An engineer at a code-review startup flagged the wrong client company as qualified and needs a few lines of Python to undo it. The flag is a zero data retention (ZDR) eligibility mark on a Claude Platform user profile, and the Anthropic Python SDK clears it through the beta update method:

```python
client = anthropic.Anthropic()

profile = client.beta.user_profiles.update(
    "uprof_011CZkZCu8hGbp5mYRQgUmz9",
    policy_attestations={"efs_edc_20261119": None},
    betas=["platform-efs-attestation-2026-11-05"],
)

print(profile.policy_attestations)
```

The `uprof_` ID is a sample to replace with the client's own. `None` sends `null` for the key, and the `betas` value is the same one that set the mark; no beta whose name starts with `user-profiles-` goes with it. The call doesn't stop ZDR traffic, so the startup must stop sending that client's requests with ZDR before running it. For a client that has Enterprise Frontier Safeguards through the startup, the mark is left in place.